To update an asset or an asset category in Zoom Contact Center, an app uses the write scope rather than an update scope. That same OAuth scope, `contact_center:write:asset_library:admin`, also handles creating assets and categories and duplicating an asset. Reading is grouped under `contact_center:read:asset_library:admin`, for both list and get calls, and removing an asset or a category falls under `contact_center:delete:asset_library:admin`. The Zoom plugin's `granular-scopes.md` in anthropics/knowledge-work-plugins lists these three scopes for the Asset Library group, whose shared resource is `asset_library`.